Long-running conversations and agentic workflows accumulate tokens turn by turn until they near the model's context window limit. If that happens regularly in your application, the Claude API can summarize the older portion of the conversation automatically, on the server, so the exchange keeps going beyond the limit. The feature that does this is server-side compaction, the primary context management strategy for such workloads, offered as a beta on Claude Mythos Preview and on Claude 4.6 and later models.